**github.com/anthropics/claude-code/issues as a fallback for feedback**

The issue tracker at github.com/anthropics/claude-code/issues is where to file a report when Claude Code's `/feedback`, `/bug`, or `/share` dialog keeps failing. It applies when `Couldn't send feedback` is followed by `(request timed out)`, `(couldn't reach the service)`, `(server returned <status>)`, or no reason at all. Issues in that repository are public, so leave out code, transcripts, and anything else confidential.